`sandbox.network.allowedDomains` lists the hosts (websites or servers) that Claude Code's sandboxed Bash commands are allowed to reach, set ahead of time in `~/.claude/settings.json`.

```json
{
  "sandbox": {
    "network": {
      "allowedDomains": ["example.com", "*.example.com"]
    }
  }
}
```

The entry `example.com` matches that host alone, and `*.example.com` matches subdomains such as `www.example.com`. Avoid listing broad hosts such as `github.com`, because a command can send whatever it reads to a host on the list.